Marta is building a chat widget on the Claude API without an SDK. She reads the raw HTTP response as it arrives, and her parser stops at the first event it does not expect. She needs the event order for streaming.

The evaluation answers in the Claude Cookbook guide "Retrieval augmented generation" (published July 2, 2024, recorded on older Claude 3 models) gave this sequence:

1. A `message_start` event opens the stream.
2. Each content block gets a start event, `content_block_delta` events and a `content_block_stop` event.
3. `message_delta` events follow.
4. A `message_stop` event ends the stream.

Ping events could occur anywhere in the stream. Marta's parser therefore has to accept a ping between any two events, repeat the start, delta and stop cycle for every block, and treat only `message_stop` as the end.